`AddSource` is the call that connects the Anthropic C# SDK to OpenTelemetry tracing. Your application makes it on its own tracer provider, in the exact form `AddSource("com.anthropic.sdk.csharp*")`, with the asterisk at the end of the name. Once the SDK's sources are registered this way, every request that the SDK sends produces one span.